Claude for Work, Claude for Enterprise claude.ai seats, and the Playground in the Claude Console are all uncovered surfaces under Access Transparency. If Anthropic personnel access content from any of them, no `anthropic_access` event, the Compliance API record of a human view, is generated. The consumer plans are excluded too: Claude Free, Pro, Max and Ultra are not eligible for Access Transparency.